Chat, Cowork, Team, and Enterprise were named by Anthropic on September 17, 2026 as coming later in a staged rollout whose starting point was Claude Code. What was being rolled out was the new version of projects, in which a user describes what needs to get done and Claude manages the work.